`paused_reason` is a read-only nested attribute of the `anthropic_beta_deployment` data source in the Anthropic Terraform provider (public beta). It explains why a Claude Managed Agents deployment is paused. Its presence follows the deployment's `status` attribute precisely: `paused_reason` is non-null exactly when `status` is `paused`, and it is null otherwise, including whenever `status` is `active`.

```hcl
output "paused_reason" {
  value = data.anthropic_beta_deployment.example.paused_reason
}
```